A developer at a real estate agency sends a wide panoramic photo of a living room to Claude and asks for a listing description. The request comes back rejected, while ordinary snapshots go through.

The Claude Messages API returned HTTP 400 with the error code `image_dimensions_too_large`. This code means that the longest side of one or more images in the request exceeds the image size limit. A panorama can cross that limit on its width alone.

Two names in the error guide the repair. `paths` lists the offending images, and `max_side_length_pixels` is the length that no side may exceed. The developer scales each image in `paths` so that neither its width nor its height exceeds `max_side_length_pixels`, or removes the image from the request, and then retries.